The `compaction` block on a Claude API message thread (beta threshold compaction) normally seeds a new thread, but async tools add a check first. Search your own copy of every message sent on the thread, including the request that reached the trigger, for a call whose latest `tool_result` has `status: "running"`. If you find one, send the full conversation without `thread`, still with the `compact_20260112` edit, placing the block after the earlier messages. Continue that way until a later block has a summary and no running call, then start the new thread from it.